Anthropic's key, rather than the customer-managed encryption key (CMEK), encrypts certain data in a Claude Enterprise organization that has set up CMEK. Examples include account data and Cowork **Global instructions**. The features that store such data keep working and stay available to members. One is excluded from that statement: the standalone Claude Design app, which is retired. Some of the remaining features can be turned off in **Settings**.